**Q: My agent spent a long time reading through a codebase and then got interrupted. If I go back to that run in the Claude Agent SDK, does it start from zero?**

No. The Claude Agent SDK keeps the run's conversation history as a session, and when you return to that session the agent has the full context it built earlier. It knows which files it already read, it has the analysis it already carried out, and it remembers the decisions it already made.

Recovering from an interruption like yours is one of three common reasons to return to a session. The other two are asking a follow-up question about work the agent finished, and branching off from that point to try a different approach to the problem.